A museum educator has reviewed the first round of test results for a skill that drafts exhibit labels. She has a page of comments and wants to know how Claude decides what to change.

Anthropic's skill-creator skill, kept in the claude-plugins-official GitHub repository, calls this stage "the heart of the loop": the test cases have run, the user has reviewed them, and the skill now has to get better based on that feedback. It gives Claude four principles. The first is to generalize from the feedback, so that the skill works beyond the few test examples. The second is to keep the prompt lean by removing what isn't pulling its weight. The third is to explain the why behind each instruction. The fourth is to look for repeated work across test cases, such as similar helper scripts that could be bundled into the skill.